**We turned on tool search in the Claude API and our request bodies are the same size as before. Wasn't `defer_loading` supposed to shrink them?**

No, the payload stays the same. `defer_loading` decides which tool definitions enter Claude's context window and has no effect on what you send. Every request must still carry the full definition of every tool in the `tools` array, deferred ones included.

The API needs those definitions on the server for two jobs: running the search over your catalog, and expanding each `tool_reference` block (a pointer to a discovered tool) into the complete definition. The saving shows up in context, where Claude starts with only the search tool and your non-deferred tools. Tool search is available on Claude 4.5 and later models.